**The path of one output file, from a Kubernetes pod to a developer's disk**

On a self-hosted Claude Managed Agents server with the preview Files API turned on, an agent returns results by writing them under `/mnt/session/outputs`. The file passes through the operator's setup and then the client's code.

*The operator's part.* On Kubernetes, an additional container in each sandbox pod copies files in and out, raising the pod's limits by 0.5 CPU and 128 MiB of memory. Its image is built in the top directory of the running release's archive, after all sandbox images have been built with that archive's scripts and `ant` version:

```bash
docker buildx build --platform "$PLATFORM" -f kubernetes/filesync/Dockerfile -t "$REGISTRY/cma-filesync:$TAG" --push .
```

Two sandbox values govern copying. `sandbox.files.enabled: true` turns it on, and `sandbox.workspace.size` must fit attached files, outputs and the working directory of a session. Each environment receives the values through its own chart upgrade, with its own release name, namespace, values files and `--set` options, for example `helm upgrade cma kubernetes/chart --namespace cma -f cma-values.yaml --wait`.

*The client's part.* Once the server has finished copying the turn's outputs, a Python SDK client pointed at the server lists the session's files and streams each output to disk:

```python
betas = ["managed-agents-2026-04-01", "self-hosted-files-2026-12-09"]

for file in client.beta.files.list(scope_id=session_id, betas=betas):
    if file.downloadable:
        with client.beta.files.with_streaming_response.download(
            file.id, betas=betas
        ) as content:
            content.stream_to_file(file.id)
        print(f"Saved {file.filename} as {file.id}")
```

The `file.downloadable` test is there because the list mixes outputs with the client's own uploads, and uploads can't be downloaded. The local name is `file.id` because two entries can share a `filename`.